The algorithmic-art skill, kept in Anthropic's anthropics/skills repository on GitHub, has Claude write an algorithmic philosophy before it writes any p5.js code. An algorithmic philosophy is a computational aesthetic movement that is later expressed through code. The skill sets six essential principles for that philosophy: algorithmic philosophy, process over product, parametric expression, artistic freedom, pure generative art and expert craftsmanship. It glosses the first of these as "Creating a computational worldview to be expressed through code".